**Scope of a parent-organization report**

A parent-organization report from the Usage and Cost Analytics API (beta) is one requested with a `read:analytics` key created at the parent level. It covers the child organizations linked under the parent at the time of the request. Usage from before a child joined is included, and all usage of an organization that has left is excluded. Child organizations with HIPAA readiness enabled are also left out, and the response contains nothing that indicates this omission.